**What does the enterprise IdP extension for MCP actually change for an ordinary employee? I only ever hear about what it does for IT.**

It takes away the service-by-service setup. Under the extension described in SEP-990, a Model Context Protocol (MCP) proposal created on 2025-06-04, end users no longer have to manually connect and authorize their MCP client to each individual service within the organization. The employee logs in to the MCP client through the company's identity provider (IdP), and the client performs the token exchanges that lead to an MCP access token.

This holds when the client is used under an enterprise IdP and has opted in to the profile. SEP-990 is Final and records the design as accepted; the current MCP specification and its changelog carry the authoritative requirements.